Two owners of Claude for government organizations compare screens over lunch. Tomasz, from the parks department, sees a dollar figure for available funds. Grace, from the library system, sees a message in the same place and no number.

Both are looking at the **Billing** page of the organization admin portal, which shows the available balance of the billing account (the funding pool behind one or more organizations) only under specific conditions. The organization must use self-managed seat tiers, whose usage draws directly from that balance. It must also either manage the account or be the only organization on it. Tomasz's department uses self-managed tiers and manages its account, so it qualifies. When an organization doesn't meet the conditions, the page says why no balance is shown, so Grace's message gives her the reason.